**Q: I'm new to Claude Desktop on third-party (3P). Long answers look chopped off in our OpenTelemetry collector. Is there a cap, and how can I tell when something was cut?**

Yes, there's a default cap. In the Claude and Code tabs, the export cuts captured model responses, tool content, and request and response bodies at 61,440 characters each. User prompts are not cut.

For request and response bodies, which you capture with the `rawApiBodies` category of `otlpContentCapture`, the body event tells you about the cut. It carries `body_truncated` set to `"true"`, and `body_length` holds the full length of the body in characters. The `otlpAttrMaxChars` key changes the limit if 61,440 characters doesn't suit you.